Multiple choices from a list of plain, unlabeled strings are expressed in a Model Context Protocol (MCP) `elicitation/create` form as an array whose mandatory `items` object has `type: "string"` and an `enum` list. The field can also set a `title`, a `description`, selection bounds through `minItems` and `maxItems`, and a `default` array.

```json
{
  "type": "array",
  "minItems": 1,
  "maxItems": 2,
  "items": { "type": "string", "enum": ["Red", "Green", "Blue"] },
  "default": ["Red", "Green"]
}
```

In schema version 2026-07-28 this is `UntitledMultiSelectEnumSchema`.